**Worked example: building Today's decisions**

The morning-plant-pulse skill in the Claude for Manufacturing plugin produces a short Operations page for each production day. Its "Today's decisions" part holds three decisions at most. Suppose that on one morning an export has failed, a press has the most downtime month to date, a customer has a quality hold open, and one other matter is pending.

The order is fixed, so the export failure is listed first. The machine decision, which concerns the worst asset by downtime month to date, is second and is about the press. The customer quality hold is third. Anything else would be ranked by what is at stake, but the three places are already full. A single line after the decisions names the fixes still waiting and links to the full Operations page.

Now suppose the press's records show a repeat failure and it has not been diagnosed since. The machine decision may run to four sentences and no more:

1. "Safety status: not assessed", required whenever there is no diagnosis since the last failure.
2. The actions.
3. One evidence line.
4. "Precaution, not a finding: …", used only with lockout advice.

Lockout appears for the press because a repeat failure or a seizure with no diagnosis since is one of the triggers. It would also appear if the press were on the lockout list or under repair. With no lockout advice, the fourth sentence is left out.

The safety label, the lockout trigger, the four-sentence cap and the decision order are all among the checks that run before the page is written.